**I'm copying commands to change our Claude Enterprise MCP tunnel and I keep wondering what they assume: which directory, which file, which name?**

These defaults hold unless a particular step says otherwise:

- **Helm** commands use the file `values.yaml` and the name `mcp-tunnel`.
- **Docker Compose** commands run in the install's deployment directory.
- **An install with another install name** uses that name in place of `mcp-tunnel` in each step and command, including those in related procedures that you follow along the way.
- **Argo CD and `kubectl apply` (Kustomize included)** follow the Helm instructions wherever no instructions exist for that tool.

As an example, if your install name were `team-tunnel`, the command `kubectl -n mcp-tunnel rollout status deployment/mcp-tunnel` would become `kubectl -n team-tunnel rollout status deployment/team-tunnel`.